**Delete a Message Batch on Google Cloud (Anthropic managed)**

On Google Cloud (Anthropic managed), Delete a Message Batch is sent to `claude.googleapis.com`:

```bash
curl https://claude.googleapis.com/v1/projects/$ANTHROPIC_GOOGLE_CLOUD_PROJECT/locations/global/workspaces/$ANTHROPIC_GOOGLE_CLOUD_WORKSPACE_ID/invoke/v1/messages/batches/$MESSAGE_BATCH_ID \
    -X DELETE \
    -H 'anthropic-version: 2026-10-21' \
    -H "Authorization: Bearer $(gcloud auth application-default print-access-token)"
```

The URL path carries the project and the workspace ID ahead of `/invoke/v1/messages/batches/` and the batch ID. The bearer token is printed by gcloud from application-default credentials. This removes a batch that has finished processing; one that is in progress must be canceled before it can be deleted.